**I'd rather give Claude Code my complete Microsoft Foundry endpoint URL. Can I set the URL and keep the resource name variable too, just to be safe?**

Keep only one of them, because Claude Code accepts only one of the two variables. The full URL belongs in `ANTHROPIC_FOUNDRY_BASE_URL`. The other variable, `ANTHROPIC_FOUNDRY_RESOURCE`, takes a bare resource name such as `my-resource` and refuses URLs. To use the URL, set the base URL variable, remove the resource variable, and restart Claude Code:

```bash
export ANTHROPIC_FOUNDRY_BASE_URL=https://my-resource.services.ai.azure.com/anthropic
unset ANTHROPIC_FOUNDRY_RESOURCE
```

If the resource variable is defined somewhere persistent, delete it there as well so that the restarted session sees only the URL.